**A nightly summary stops after a cleanup**

After an administrator tidied up old resources on Friday, Lena's nightly support-ticket summary stopped arriving, although nobody had switched it off.

The summary runs as a scheduled Claude Managed Agents deployment (beta), an agent bound to an environment, credentials and a cron schedule. When a scheduled fire records a failed run whose error auto-pauses the deployment, `paused_reason` has `type: "error"`, and `error.type` tells Lena which dependency was archived:

- `agent_archived_error`: the deployment's agent
- `environment_archived_error`: its environment
- `workspace_archived_error`: its workspace
- `memory_store_archived_error`: a memory store it references
- `vault_archived_error`: a vault (stored credentials) it references

Her deployment object shows:

```json
{
  "status": "paused",
  "paused_reason": {
    "type": "error",
    "error": { "type": "vault_archived_error" }
  }
}
```

The cleanup had archived a vault that supplies credentials to her sessions.